**Troubleshooting: domain limits for Claude's web tools on Microsoft Foundry**

*Symptom.* A developer who calls Claude through Microsoft Foundry wants a recipe assistant to search only a handful of cooking sites. A colleague on the Claude API did this by editing an agent toolset in Managed Agents and sending a beta header, and the developer cannot tell whether the same route applies on Foundry.

*Cause.* Web domain restrictions, the lists that decide which sites the `web_search` and `web_fetch` tools may reach, differ in availability by platform. For Microsoft Foundry and for Claude Models on Google Cloud (Google managed), the Messages API is the only API listed for this feature. There it has Available status and covers all models. Neither platform has a Managed Agents listing for it.

The colleague's platform belongs to a different group. On the Claude API, Claude Platform on AWS and Claude Models on Google Cloud (Anthropic managed), the feature is Available in the Messages API and in Beta in Managed Agents, for all models in both cases.

*Fix.* Use the Messages API and put the restriction on the tool definition inside the request. Add `allowed_domains` to the `web_search` or `web_fetch` tool so that it reaches only the named hosts, or add `blocked_domains` to keep it away from the named hosts. For the recipe assistant, that means `allowed_domains` on `web_search`, filled with the cooking sites.

*About the header.* The colleague sent `managed-agents-2026-04-01` because Managed Agents requires that beta header. It has no role in this fix, since no beta header is listed as required for domain restrictions in the Messages API.

*Watch for.* Google Cloud appears in both groups. Confirm whether a deployment is Anthropic managed or Google managed before planning around Managed Agents.